# Five mistaken beliefs about upgrading the `anthropic` Python SDK to 1.x

**"`httpx2` is a new library that I have to learn."** The `anthropic` Python SDK 1.x sends its HTTP traffic through `httpx2`, which is the maintained fork of `httpx`. The fork is API-compatible: the classes are the same and they behave the same way.

**"Every timeout and retry setting needs rewriting."** The switch concerns `httpx` objects that you hand to the SDK or get back from it. A plain number is not such an object, so this client needs no edit:

```python
from anthropic import Anthropic

client = Anthropic(timeout=30.0, max_retries=3)
```

**"My Python 3.9 deployment breaks once 1.x is published."** The minimum interpreter for 1.x is Python 3.10, but a 3.9 environment is not forced onto it. There, `pip` goes on selecting the last 0.x release. The floor matters when you adopt 1.x. At that point any 3.9 declaration has to be raised, whether it lives in `requires-python`, trove classifiers, a CI matrix, tox or nox environments, or a `python:3.9` base image.

**"A major version means migrating to Pydantic v2."** Both Pydantic v1 and Pydantic v2 are still supported in 1.x. The environment changes are limited to the Python floor and the pins for `anthropic`, `httpx-aiohttp`, `httpx` and `httpx2`.

**"`DefaultAioHttpClient()` still depends on `httpx-aiohttp`."** In 1.x the aiohttp transport is bundled inside the SDK, and the `anthropic[aiohttp]` extra brings in `aiohttp` and nothing more. Remove the `httpx-aiohttp` pin if it existed only to make `DefaultAioHttpClient()` work. If the project uses that package for another purpose, the reason to remove it does not apply.